# Worked example: a query cut off twice in `/math-proof:siege`

In the math-proof plugin's `/math-proof:siege` skill, a worker sub-agent signals that it has finished by making the last line of its answer file an end line. For a query with the stem `round2_q3`, that line is:

```
=== END OF ANSWER round2_q3 ===
```

Suppose a usage limit interrupts this worker midway. Once the whole wave of workers has returned, the skill's bookkeeping script finds no end line in `round2_q3.answer.md`. It reports "partial" and moves the file to `DIR/round2_q3.partial.md`, where DIR is the run directory. The move keeps one rule true: any file named `.answer.md` is a finished answer.

The orchestrating session then writes one line to `DIR/index.md`. Its last field, shown here as "abstract", holds the first 300 characters of the worker's reply to the session, with newlines turned into spaces. It is not taken from the answer file.

```
round2_q3 | partial | abstract
```

Since the query is unanswered, it gets exactly one relaunch with a fresh worker, in the same message as any other unanswered queries of the wave. The new prompt includes a paragraph pointing to the partial file and telling the worker to trust none of it as established. After these workers return, the script's `answers` command runs over every stem of the wave.

Say the second worker is cut off too. The query stays partial, and the script keeps the longer unfinished file as `DIR/round2_q3.partial.md` and the other as `DIR/round2_q3.partial.prev.md`. The session extends the existing index line instead of adding a second:

```
round2_q3 | partial | abstract | re-run: partial | abstract
```

Whenever a re-run status appears on a line, it is the one in force.